# Version guide: what Unified Claude does in each Claude Desktop on 3P release

Unified Claude combines chats and agentic tasks in the Claude tab of Claude Desktop on third-party platforms (3P). Several of its behaviors depend on the app version.

**20.3155.0.** Versions before this one start a chat instead of a task on a device where the app finds that Claude's virtual machine can't run. From this version on, a new user is asked what kind of work they do before the home screen appears, and product analytics can include the answer while they are on. Only a user whose account's data folder on the device holds nothing from earlier use counts as new, so an update doesn't trigger the question. It is also skipped on a Windows virtual desktop that the app recognizes as resetting at sign-out.

**20.10192.0.** Before this version, a Windows device with the legacy `.exe` install starts a chat rather than a task. In this version or later, when a user attaches a text file containing instructions and doesn't say what to do with it, Claude usually asks before following them, unless the message says to follow them right away.

**20.24353.0.** This version and later ones offer **Research** in the **+** menu of the message box: Claude searches the web and the user's connectors and writes a sourced report. One message can take dozens of inference provider requests, which count toward the user's token limit. No dedicated configuration key exists. With web search turned off, or with none from the provider and none configured, Research uses connectors only and isn't offered to users without a connector.